**When model IDs must be entered by hand for Claude Platform on AWS**

An admin typing an ID such as `claude-sonnet-5-5` into Claude Desktop on 3P uses the same identifier that the Claude API uses, since Claude Platform on AWS shares those model IDs. Manual entry is not needed with an API key or a key-printing helper script, because Claude Desktop then discovers what the workspace offers. It is needed for the other two methods, where a minimum of one entry goes under **Models**: AWS sign-in and AWS profile.